All outbound traffic from a wine-cellar inventory app passes through a company proxy, and someone configured it to append `managed-agents-2026-04-01` to the `anthropic-beta` header of every Claude API request. Agent and session calls succeed, yet each attempt to reach the sommelier agent's stored notes returns a 400.

Those notes live in a memory store, part of Claude Managed Agents (beta). The Python SDK already sets `agent-memory-2026-07-22` on `client.beta.memory_stores.*` calls, so the proxy turns one value into two, and a memory store request that carries both is rejected with a 400. The memory value replaces the Managed Agents value; it is never added to it. A memory store request should arrive with only this:

```
anthropic-beta: agent-memory-2026-07-22
```

The developer removes the proxy rule. Nothing else breaks, because the SDK sets `managed-agents-2026-04-01` on agent and session calls by itself.